**Q: New to this. If I paste a 20-page report into a prompt and ask about one detail, does it matter which page the detail is on?**

It does. With a 20-page document pasted into a prompt, a large language model is more likely to miss something on page 11 than something on page 1 or page 20. Page 11 sits in the middle of the context, and transformer attention patterns weight the edges of the context window more heavily than the middle. This is a matter of likelihood: a detail on page 11 is at greater risk of being overlooked, not certain to be lost. When you give Claude a long document, think about where the important material sits and whether all 20 pages need to be included.